Switching windows is what wears Marcus down. He plans an automation in a chat with Claude, then leaves the chat to build it by hand in his company's automation platform, then returns with questions. He wonders whether the planning and the building could happen in one place.

If the platform is Tines 3B, they can. The Tines 3B connector in the Claude marketplace lets Claude work directly in a user's 3B tenant, all through a conversation. Its listing names two areas of work: building, running, and shipping workflows, and managing the workspace around them. The stated result is that users can create, test, and ship apps, agents, and automations on Tines 3B without leaving Claude. Marcus adds the connector with the listing's "Add to Claude" link, signs in with his 3B account, and describes in the chat the workflow he wants.